**Shift handoff: a paused support triage agent**

Two administrators discuss a Claude Managed Agents agent that risk detection flagged earlier in the day.

**Dana:** The support triage agent followed instructions hidden in a ticket, and the session came back as high-risk. I wanted it stopped before making changes, so I went to the page with its findings, clicked **Pause agent**, and confirmed.

**Ravi:** What did the pause do?

**Dana:** Three things. Every running session stopped, new sessions are blocked, and the sandboxes of all its sessions ended.

**Ravi:** The sandboxes return once I resume, though?

**Dana:** They don't. Resuming won't bring them back.

**Ravi:** Understood. What's left for me?

**Dana:** The middle step and the last one. The fix for this finding is to turn off the tools that the agent doesn't need. Apply that and update the existing sessions while it's paused. After that, click **Resume**, and confirm with **Resume agent**.

**Ravi:** And the sessions that the pause stopped?

**Dana:** A stopped session picks up again at its next message. New sessions can start again too.

**Ravi:** Is there any chance it ends up paused again?

**Dana:** Yes. We have automatic pause turned on for risk detection, so the next check can pause the agent a second time.